# Managing long conversations in the beta Claude Messages API

A conversation sent to the beta Claude Messages API (`POST /v1/messages`) grows with every turn. The `context_management` body parameter holds a list of `edits` that control how Claude manages that context across requests.

**Compaction.** An edit of type `compact_20260112` automatically compacts older context once a trigger threshold is reached. The optional `trigger` is an `input_tokens` trigger, and it defaults to 150000 input tokens. Two more fields are optional: `instructions`, a string of additional instructions for summarization, and `pause_after_compaction`, a boolean that sets whether to pause after compaction and return the compaction block to the user.

**Thinking blocks.** An edit of type `clear_thinking_20251015` removes thinking blocks from older assistant turns. Its `keep` field says how many recent turns retain them. It takes a `thinking_turns` count, or one of two alternatives: the string `"all"` or the object `{"type": "all"}`.

```json
{
  "context_management": {
    "edits": [
      {"type": "clear_thinking_20251015", "keep": "all"},
      {
        "type": "compact_20260112",
        "trigger": {"type": "input_tokens", "value": 100000},
        "instructions": "Preserve the list of open bugs.",
        "pause_after_compaction": true
      }
    ]
  }
}
```

**Budget tracking.** A separate object, `output_config.task_budget`, configures token budget tracking across contexts. Its `type` is `"tokens"`, currently the only supported type. The `total` field is the budget across all contexts in the session and must be at least 1024. The optional `remaining` field has a minimum of 0 and defaults to `total`; an application that implements compaction client-side uses it to track usage from one context to the next.

```json
{"output_config": {"task_budget": {"type": "tokens", "total": 400000, "remaining": 250000}}}
```